**Self-Review Briefing: Four Checks on a Claude for Legal Plugin Change**

Anyone editing a plugin in anthropics/claude-for-legal can test a change against four points from the repository's contributing guide. Two files matter throughout: SKILL.md, which gives one skill's step-by-step instructions, and the plugin's CLAUDE.md, which holds guardrails shared by all its skills.

*Doctrine.* Check whether the skill contains the legal doctrine that its scope implies. If one of its modes covers patents, design patents need to be covered. If it covers overtime, the regular-rate formula needs to be there. A pointer of the "and also think about" kind does not meet the standard; the guide asks for the actual checklist.

*Gate wording.* A gate is a hard rule written into a skill, such as declining to compute an answer. Read each gate header and confirm that the gate is default-on. The heading should be phrased as the gate, with any exemption narrowed in a sub-bullet beneath it, never the other way around. An important condition tucked into parentheses is what the guide calls a load-bearing parenthetical, a bug waiting for the next edit to reintroduce it.

*The net.* Confirm that the change leaves the shared guardrails in CLAUDE.md intact. Contributors are told not to remove them. The aim is a skill that does not need the net, which is different from a plugin that has none.

*Structure.* Run `scripts/validate.py` and `scripts/lint-tool-scope.py`. These two validators check the structural invariants on which the plugin loader depends.